**Is the runner-infra.md file in anthropics/oncall-kit drawn from real Anthropic incidents?**

No. The file `skills/triage/references/runner-infra.md` in Anthropic's GitHub repository anthropics/oncall-kit is a worked example of a triage reference for CI runner-infrastructure failures, and its content is fictional. It is set in the kit's made-up "webshop-CI" universe, so incident numbers such as INC-113 refer to invented events. The real version for a given team is drafted by the Mine phase of `oncall-setup`, working from that team's own incident history and keeping the same structure as the example. If a team's on-call doesn't have this failure class at all, the kit says to delete the file.